**Our terminal app prints each piece of a tool argument as Claude writes it. I assumed that once I touch the fragments, assembling them becomes my job too. True?**

No. In streamed Claude tool use, reacting to fragments and assembling them are separate concerns. Your app can handle each fragment on arrival and leave the full input to the SDK's accumulator helper, which joins the fragments for you. Inside a `client.messages.stream(...)` block in the Anthropic Python SDK:

```python
for event in stream:
    if event.type == "input_json":
        print(event.partial_json, end="", flush=True)
final_message = stream.get_final_message()
```

The loop only prints. The complete input is then available as `block.input` on the `tool_use` blocks in `final_message.content`. Set `eager_input_streaming` to `true` on the tool so that fragments arrive as Claude generates them; the input may then be partial or invalid JSON.